`x-should-retry` is a response header, with the value `true` or `false`, that the Anthropic PHP SDK obeys when deciding whether to retry a Claude API request. If the header is present, the SDK follows it instead of the status code. A second header, `retry-after`, governs the pause between attempts: the SDK waits as long as it says, or else uses a short exponential backoff.